The token exchange in Claude Workload Identity Federation trades a workload's identity token, a JWT, for an access token. The Claude SDK and the `ant` CLI handle it for the workload: the client exchanges the identity token on the first request, and before the access token expires it reads the identity token again and repeats the exchange. With curl, the workload makes the exchange itself, receives a short-lived `org:admin` bearer token, and sends it in the `authorization: Bearer` header.